The file-not-found 404 of the Claude Compliance API has two bodies, chosen by the kind of ID in the request:

```text
File not found: 0d3b8f72-6c1e-4a59-b2de-7f4c9a1e5b60
```

```text
No file is found with the provided id.
```

The first answers a `claude_file_...` ID on the file endpoints and the generated-file endpoints, and it quotes the file's underlying UUID rather than the ID that was sent. The second answers a `claude_proj_file_...` ID. Both can mean that the file was deleted or does not exist in an organization the key can read.